**What do I actually have to run on my machines for a Claude Code self-hosted environment? Would a Windows box do?**

A self-hosted environment (public beta on Team and Enterprise plans) involves two processes that you run. The runner executes Claude Code cloud sessions on your hosts. The autoscaling orchestrator, which is optional, starts runners as sessions queue up. Each one has its own set of flags.

Both run on Linux or macOS hosts, and defaults such as `/workspace` and `~/.claude` assume those systems. Windows isn't a supported runner host. To get the authoritative flag list for the version you have installed, run:

```
claude self-hosted-runner --help
```